A plant geneticist asks Claude to install a Python package whose maintainers published a new release three days ago. After the install, the version number is the older one, and on another attempt the install fails outright. She suspects a broken mirror.

The more likely cause is a deliberate delay in Claude Science (beta), which needs a paid Claude plan. Some Python installs in Claude Science pass over any release on PyPI, the Python package index, that is less than seven days old. The delay guards against a release that was hijacked. It can show up in two ways: the install falls back to an earlier version, or it doesn't complete. If the older version suits her analysis, she can keep it. If she needs the new release and trusts it, she can ask Claude to install that exact version without waiting.